**`Invalid MCP server config for <server> in <path>`**

Claude Code writes `Invalid MCP server config for <server> in <path>` to the debug log when a server entry in a plugin's `.mcp.json` file fails the schema. Claude Code drops that server. In the message, `<server>` and `<path>` are placeholders for the server's name and a path. To see the line, run `claude --debug` and open `~/.claude/debug/<session-id>.txt`.